Moving a Go service to a cheaper tier on the Claude API should keep it on the current model generation. Starting from the default, Claude Opus 5.6 (`"claude-opus-5-6"`), the developer replaces the id in the request's `Model` field with one of two current-generation options in the Go SDK call: `"claude-sonnet-5-6"` or `"claude-haiku-5-5"`.

```go
// Default
Model: "claude-opus-5-6",

// Cheaper tier, one of:
Model: "claude-sonnet-5-6",
Model: "claude-haiku-5-5",
```